**Decision guide: which Claude Code 2.1.69 addition fits the situation**

Each situation below is matched with a feature that version 2.1.69 of Claude Code introduced.

**Go programs such as `gh`, `gcloud` or `terraform` need to verify TLS certificates, and a custom MITM (man-in-the-middle) proxy is configured with `httpProxyPort`.** The relevant setting is `sandbox.enableWeakerNetworkIsolation`. It exists for macOS only, so it does not apply on other operating systems.

**Standard OAuth discovery fails for an MCP (Model Context Protocol) server.** Specify a custom OAuth metadata discovery URL with the server's `oauth.authServerMetadataUrl` config option.

**A claude.ai MCP connector is missing from the tool list.** Look for a notification. As of 2.1.69, connector failures display one, whereas they had previously vanished from the list silently.

**A skill must reference its own directory.** Use the `${CLAUDE_SKILL_DIR}` variable in the SKILL.md content.

**A plugin sits in a subdirectory of a git repo.** Choose the plugin source type `git-subdir`.

**A Remote Control session needs a recognizable title in claude.ai/code.** Pass the optional name argument, either as `/remote-control My Project` or by adding `--name "My Project"` to `claude remote-control`.

**A user wants voice input in another language.** Check the expanded list. Voice speech-to-text (STT) gained 10 languages in 2.1.69, for 20 in total. The new ones were Czech, Danish, Dutch, Greek, Norwegian, Polish, Russian, Swedish, Turkish and Ukrainian.